**What are my options for making the MCP connector reuse a tool list it already fetched?**

You have two, and both are in beta and need `mcp-client-2026-09-15` or `mcp-client-2026-11-21`. With either header, a Claude Messages API response opens with an `mcp_tool_listing` block for each server the API asked for tools.

The first option suits a continuing conversation. Send the assistant message back unchanged, listing block included, and keep the same beta header. The API then uses the recorded list and does not query the server again.

The second option is explicit pinning. Copy the block's `tools` array into the `tools` field of that server's `mcp_toolset`, the entry in your request's `tools` array that configures the server's tools. The API skips asking the server, and the toolset contains exactly the entries you copied, with `default_config` and `configs` applied.